**A short label under an "Agents" heading**

The sidebar of a warehouse inventory app is narrow, and long entries get cut off on handheld scanners. One menu is headed "Agents" and lists the automated helpers available to floor staff. The developer adding a new helper wants the shortest entry that is still permitted.

For a helper built on Claude Managed Agents (beta), the branding guidelines allow the plain name "Claude" when it sits within a menu already labeled "Agents". This sidebar meets that condition:

```text
Agents
  Reorder Bot
  Claude
```

The permission depends on the heading. If the team later renames the menu "Tools", or moves the entry into a dropdown with another title, the condition no longer holds, and "Claude Agent" is the allowed name that is preferred for dropdown menus. Referencing Claude is optional in either layout.